GitHub Enterprise Server (GHES) support in Claude Code connects an organization's self-managed GitHub instance to Claude Code, so the repositories that Claude works on can live on that instance rather than on github.com. The support covers cloud sessions, code review, and plugin marketplaces hosted on the instance. It is offered on the Team and Enterprise plans.